Imagine `messages` ending with the update `Job 12: 120 of 228 tests done so far. FAILED test_login`, stored just before the process was told to quit, with no reply from Claude after it. Adding another result for that call is the wrong move on the Claude Messages API. The async tool call is ended by swapping the update for a `failed` result that preserves its output, which would otherwise vanish:

```json
{
  "type": "tool_result",
  "tool_use_id": "toolu_01",
  "content": "Job 12: 120 of 228 tests done. FAILED test_login. This tool call was stopped before it finished. Its outcome is unknown.",
  "status": "failed"
}
```